**Putting a connector request block in place and removing it**

One path, /v1/organizations/connector_request_blocks/{directory_connector_id}, handles both adding and removing an organization's connector request block. A POST there yields a `BetaConnectorRequestBlock`, and a DELETE yields a `BetaDeletedConnectorRequestBlock`. Each call takes just the `directory_connector_id`. Python developers who look for `create` on this resource in Anthropic's SDK will not find it: the POST method is `set(directory_connector_id)` and the DELETE method is `delete(directory_connector_id)`, both beta and both on `client.beta.organization.connector_request_blocks`, where `client` is the SDK client.

```python
blocks = client.beta.organization.connector_request_blocks
blocks.set(directory_connector_id)     # BetaConnectorRequestBlock
blocks.delete(directory_connector_id)  # BetaDeletedConnectorRequestBlock
```